An IT administrator at a logistics company rolled out Claude inside Word through the company's Amazon Bedrock setup, so that staff need no individual Claude accounts. He later adjusts the organization's model access settings for Claude.ai, yet the models offered in Word stay the same.

He changed the wrong control. When Claude for Word, the add-in that brings Claude into Word, connects through a third-party platform, the organization's Claude.ai model access settings do not decide which models appear. The list comes from that platform and from the admin's configuration instead. This holds for Amazon Bedrock, Google Cloud Vertex AI, Microsoft Foundry, and an LLM gateway.

To change what staff can pick in Word, he should look at which models are available on Bedrock and at his own configuration of the deployment. The guide "Use Claude for M365 with third-party platforms" covers the details.